**"This plant's scope" in Claude for Manufacturing**

In Claude for Manufacturing onboarding, a plant's ERP scope consists of three answers. The first is the subsidiary, where the account has more than one. The second is the set of locations that are this plant, by name or ID. The third is which items are its parts: an item class, a prefix such as `PN-`, or a list. The user confirms each answer, and none is taken from a pattern alone. The `data-consolidate` skill scopes every pull by them. If they are missing, it reports *scope not set* as a gap and never guesses.